`scribe` is a skill in the partner-built Zoom plugin for Claude, kept in Anthropic's knowledge-work-plugins GitHub repository. It serves as background reference for Zoom AI Services Scribe, Zoom's transcription service, and its frontmatter marks it as not user-invocable:

```yaml
name: scribe
user-invocable: false
```

Its description says to use it after routing to a transcription workflow, when the work involves uploaded or stored media, Build-platform JWT auth, fast mode transcription, batch jobs or transcript pipeline design.